**I assumed the Rust Analyzer LSP plugin for Claude Code only reports problems and leaves formatting and refactoring to other tools. Is that right?**

No, it does more than report problems. According to its listing in the Claude plugin marketplace, the Rust Analyzer LSP plugin supports refactoring operations, which restructure existing code, and it has integrated formatting through rustfmt, the Rust code formatter. The plugin also supports code navigation for `.rs` files, the files that hold Rust source code. These three capabilities sit alongside its diagnostics from rustc and clippy, so refactoring, formatting and navigation are all part of what it brings to Claude Code.